Connecting a custom gateway to Claude Tag requires no involvement from Anthropic, because the organization does it in its own Claude Tag admin settings. Two roles can perform the step: an organization Owner, or an admin who holds full Claude Tag management permission. The `anthropics/claude-tag-wif-gateway-sample` README describes this arrangement and reports that the feature it belongs to, Federated cloud access, is in public beta.